Omar, a freelance developer, has the ID of a file held by Anthropic's API. He requested /v1/files/ plus that ID by hand, expecting the document itself, and got a description of the file instead.

That path is the metadata endpoint. The Anthropic TypeScript SDK keeps the two jobs apart under `client.files`. `retrieveMetadata` sends GET /v1/files/{file_id} and returns `FileMetadata`. `download` sends GET /v1/files/{file_id}/content and returns a `Response`, so it is the call for the file's content. Each takes the file ID first and a parameters object second.

```ts
client.files.download(fileID, { ...params })         // .../content -> Response
client.files.retrieveMetadata(fileID, { ...params }) // -> FileMetadata
```

Autocomplete may lead Omar to look for a plain `retrieve`, as on `client.models`, but on files the lookup method is named `retrieveMetadata`.